**Why the federation rule comes after the issuer and the service account**

In a workload identity federation setup script for Anthropic, the rule cannot be the first thing created, because it joins two existing objects. One is the service account, returned as `sa` by `client.beta.organization.service_accounts.create(name="inference-worker", organization_role="developer")`. The other is the issuer, returned by `federation.issuers.create`. With both return values kept, the Python call to `federation.rules.create` receives `issuer_id=issuer.id` and `target={"type": "service_account", "service_account_id": sa.id}`. These Claude Admin API endpoints are OAuth-only, so the whole sequence runs with an `org:admin` OAuth token and not an API key.